**A release as an edit to running Claude conversations**

A release of your application that modifies the system prompt or tool definitions acts as a change inside every Claude API conversation already underway on a model with preserved thinking. That can include the very fix that makes your code append-only, meaning code that adds updates at the end and never edits earlier content. Give the revised `system` and `tools` to new conversations. When the release removes a tool or changes an instruction for safety, running conversations need it as well: append a system message with a `tool_removal` block (and the beta header for your case) or with the instruction.